Can a writing assistant built on Claude Fable 5.1 ask for a summary of its conversation while running on Google Cloud or Foundry? It can, through the on-demand compaction beta of the Messages API, on Claude Models on Google Cloud (Anthropic managed), Claude Models on Google Cloud (Google managed) and Microsoft Foundry (hosted on Anthropic). Claude Fable 5 and Claude Fable 5.2 have the same coverage. The exception is Microsoft Foundry (hosted on Azure), whose list for the feature includes no Fable model.